Consider two Claude Managed Agents agents: one is a general coding helper with no fixed task, and the other has a job that explicitly involves searching the web. The first keeps both web tools off, because an open-ended job is not a reason to turn them on. The second needs search and can have it without also getting fetch. The mechanism is the `enabled` flag on the `web_search` and `web_fetch` entries in the `configs` array of the `agent_toolset_20260401` toolset. Here is the second agent's setting in Ruby.

```ruby
configs: [
  {name: "web_fetch", enabled: false},
  {name: "web_search", enabled: true}
]
```